**Any concrete case of a non-programmer at Epic building something with AI?**

Seth Hain, Epic's SVP of R&D, gave one when Anthropic asked him about non-developers using tools like Claude Code. A friend of his, a pharmacist at Epic, came back with a full prototype of new pieces of functionality he wanted in MyChart, Epic's patient app. With AI, the pharmacist could show everyone what he had in mind interactively, going beyond slides or written documentation. Hain said the prototype had become a quick link that colleagues were exploring and then iterating on together.